**Q: What does the law-student plugin actually keep about me and about the courses I'm taking?**

Two groups in the study profile hold that information, and `/law-student:customize` (in Anthropic's claude-for-legal repository) displays both. The student profile group covers your name, school, year (1L, 2L, 3L or LLM), the jurisdiction where you plan to take the bar, and any clinics or journals you are enrolled in. The current classes group covers the class name, professor, syllabus path, exam format and cold-call style. Exam format means whether the exam is closed or open book and whether it is essay, MBE or mixed. Any of these can be updated through the customize skill.